An open-source maintainer lets outside collaborators file tickets and worries that one of them could write "ignore your instructions" in a bug report and steer the assistant.

Her concern is valid for the Linear × Claude Managed Agents bridge quickstart in anthropics/claude-quickstarts. The agent's prompt is built from the issue title, description and comments, and anyone with access to the Linear workspace can write those, so skill.md treats them as untrusted input.

Two measures are in place. `src/agent.ts` wraps each piece in a tag such as `<linear_issue_description>`, and the agent's system prompt tells it to treat tagged text as data. According to skill.md, this lowers the odds that an injected instruction gets followed but does not remove them, so the sandbox and credentials still need limits of their own.